**Q: I'd like to read the versions of memories in my memory store from Python. I expected them to hang off each memory in the Anthropic SDK. Where are they?**

They hang off the store. In the Anthropic Python SDK, the beta resource is `client.beta.memory_stores.memory_versions`. Use `list(memory_store_id, **params)` to send GET /v1/memory_stores/{memory_store_id}/memory_versions, which returns `SyncPageCursor[BetaManagedAgentsMemoryVersion]`. Use `retrieve(memory_version_id, *, memory_store_id, **params)` to send GET /v1/memory_stores/{memory_store_id}/memory_versions/{memory_version_id}, which returns one `BetaManagedAgentsMemoryVersion`. The store's ID is the first argument of `list` but keyword-only in `retrieve`.

```python
# client is your Anthropic Python SDK client
versions = client.beta.memory_stores.memory_versions.list(memory_store_id, **params)

version = client.beta.memory_stores.memory_versions.retrieve(
    memory_version_id,
    memory_store_id=memory_store_id,
    **params,
)
```